**Comparison: CAMI and SAMI, two of Cox Communications' "ami" agents**

Cox Communications named its family of marketing and sales agents "ami," the French word for friend. The June 29, 2026 Claude case study on Cox and Accenture describes two members, CAMI and SAMI. Like the rest of the family, SAMI runs on Claude through Amazon Bedrock, and it picks up where CAMI leaves off.

| | CAMI | SAMI |
|---|---|---|
| Role | Marketing member of the suite | Sales side of the suite |
| Main work | Generates the campaign brief, plans the work, produces tailored content | Can help proactively identify high-priority opportunities for a seller and help pursue them |
| Output | Marketing content and sales collateral | Prep documents, call scripts, customer emails |
| Tailoring | Each of 120 micro-industries and eight customer segments | A recommended script specific to the micro-industry |
| Competitive input | Competitive intelligence about the customer's area | Competitive intelligence from public signals |

CAMI stands for Content and Audience Mapping Intelligent assistant. It works from a shared knowledge base and takes into account how many products a customer already has and how the customer uses them. One campaign can produce roughly 32 pieces, all flowing into Salesforce, for 50-100 campaigns annually. The case study says that this personalized content began lifting conversion where the broad approach had stalled and got campaigns to market faster.

SAMI automatically assembles material that a seller once built by hand. Besides the script and the competitive intelligence, it brings together account history, product usage, prior call-center sentiment and propensity to buy.